To build the bucket, KMS key, and IAM roles yourself for customer-owned storage on Amazon S3 in Enterprise Frontier Safeguards (beta), you need a template, an external ID, and role ARNs. Reproduce every setting in the template, since **Test setup** checks parts of your work against it. Swap each `${…}` placeholder for your own value, using `aws` as the partition. All three inputs come from the **Create in AWS** step of the Claude Console's **Connect storage** dialog: **CloudFormation** downloads the template, and **Your own tooling** shows the external ID and role ARNs.